**Accepting a suggested prompt in Claude Desktop**

A suggested prompt, the gray next-message text that Claude Code can show in the Code tab's empty prompt box, is accepted with **Tab** or **Right arrow**. Either key moves the suggestion into the prompt box, where you can edit it before pressing **Enter** to send. **Enter** alone does not send a suggestion that hasn't been accepted yet. To ignore the suggestion and write something else, start typing.